A lawyer at a regional insurer wrote an AI policy that named each model the company used, and the tools have since been replaced. He wants the next version to last longer.

The policy-monitor skill in the `ai-governance-legal` plugin, part of Anthropic's claude-for-legal repository, drafts suggested policy language with this problem in view. The skill holds that AI policy language is unusually prone to becoming outdated, because the field moves fast and vague language ages better than specific commitments. Its drafting standards therefore tell Claude to prefer durable wording. "AI-assisted" is preferred over naming specific models that will change. The phrase "automated or AI-assisted decisions" is preferred over technical descriptions. In the insurer's case, a suggested sentence would call the work AI-assisted and leave the model names out. The lawyer reviews and approves every change.